A Managed Agents session mounts an uploaded file by its file ID, so a CSV on your disk has to be uploaded first to obtain one. With the Anthropic Java SDK, wrap the local path in `FileUploadParams` (package `com.anthropic.models.beta.files`) and hand it to the upload method under the beta namespace, `client.beta().files().upload`. Read `file.id()` from the result and pass it along when you mount the file.

```java
var dataCsv = Path.of("data.csv");

var file = client.beta().files().upload(FileUploadParams.builder()
    .file(dataCsv)
    .build());

var fileId = file.id(); // used later to mount the file in a session
```